**Q: Would "Gets the stock price for a ticker." pass as a Claude API tool description? If not, what's missing?**

It's too brief and leaves Claude with open questions. A good `description` for `get_stock_price` reads:

```text
Retrieves the current stock price for a given ticker symbol. The ticker symbol must be a valid symbol for a publicly traded company on a major US stock exchange like NYSE or NASDAQ. The tool will return the latest trade price in USD. It should be used when the user asks about the current or most recent price of a specific stock. It will not provide any other information about the stock or company.
```

The longer version adds four things: which tickers are valid, what comes back and in which currency, when to call the tool, and what it does not provide.